At a market research firm, an agent compiles competitor reports in long runs with a spending limit on each. Analysts sometimes wait all afternoon for a report that stopped being written at noon. The developer's workaround is a script that compares timestamps to guess which runs have stopped.

Claude Managed Agents (beta) reports these situations directly through two webhooks, which are notifications sent to the firm's server:

- `session.budget_reached` reports a session that reaches a budget.
- `session.status_terminated` reports a session that terminates.

Because the names differ, the developer can handle the cases differently. A budget notification might go to the person who approves research spending, while a termination goes to the on-call engineer. The handler should verify the signature on each delivery. The amount of a Managed Agents budget is in cents, so "500" is $5.